**Read-only roles are harmless for the Agent Proxy's Google identity, right? I was going to skip them in my review.**

Include them. Some read-only Google Cloud roles contain read access to disks, and reading disks is among the rights that the self-hosted Agent Proxy's Google Cloud identity must not have, under the rules for protecting the proxy's VM and its disk.

Review the roles at each level where they can be granted. Start from each VM's disk and service account, and work upward until you reach the organization. Looking at a single level isn't enough, and neither is looking only at roles that can write.